**Q: Profile creation event lists exactly 100 repos. We granted more. Where's the rest?**

The lists are capped. In a `github_access` entry of the Compliance API's `ccr_agent_proxy_profile_created` activity, `repos` (the owner/name labels) and `repo_ids` (the numeric GitHub IDs) each include at most 100 entries.

Two other fields in the same entry tell you what is missing. `repos_truncated` is a boolean that indicates the list was capped and omits some granted repositories. `repo_count` is the total number of repositories that the Claude Code agent proxy profile can read and write to, including the omitted ones. If a profile was granted 130 read-write repositories, `repo_count` is 130 even though the lists stop at 100. Use `repo_count` for totals, not the array length.